A quote line whose model is adapted from an earlier part gets a document named `<inquiry>_L<line>_<part>_R<rev>`, identical in form to one built from a drawing, and it is always a new document. That is the rule for path B of `rfq-to-quote`. A design variant is labelled differently: its document takes the variant's ID so it can be traced to its parameter set (see `variant-generation.md`), or, if the engineer requested it, the variant is a clearly named configuration of the base model. Both conventions come from `adapt-prior-model.md` in the Claude for Manufacturing plugin.